A developer building a sports-recap bot on Claude Fable 5.1 pastes a sample exchange into the system prompt to show how to summarize articles without unmarked copying. The sample response opens with two placeholder lines:

```text
[web_search: Harbor Bridge closure Riverton Ledger]
[web_search: Harbor Bridge closure Coast Dispatch]
```

His bot has no tool by that name. Its own tool is called `find_article`.

The lines stand for tool activity, so he should replace them with his own tool's name. Claude Fable 5.1 then reads them as templated tool output rather than literal text to emit in a reply. After the change, the example reads:

```text
[find_article: Harbor Bridge closure Riverton Ledger]
[find_article: Harbor Bridge closure Coast Dispatch]
```

The example's user request and its explanation of why the response is correct stay as they were.